At a bicycle shop, the parts-lookup assistant has just failed to decode a streamed tool call, and the developer needs the exact shape of the reply. The tool uses fine-grained tool streaming (`eager_input_streaming: true`), so the Claude Messages API sent its input without validation.

The reply is a `tool_result` content block, the block that answers a tool call:

```json
{
  "type": "tool_result",
  "tool_use_id": "toolu_01A09q90qw90lq917835lq9",
  "is_error": true,
  "content": "{\"INVALID_JSON\": \"<the unparseable input you received>\"}"
}
```

Two details are easy to miss. The `is_error` field is set to `true`, and `content` holds the `INVALID_JSON` wrapper serialized to a string, which explains the escaped quotes. A JSON library should build that string so special characters are escaped correctly.

The pattern does not cover a strict tool call whose block stays open. Such a call is left out of the next request.